`modal.Volume`, which stores session transcripts by default in the Modal deployment of Anthropic's claude-cookbooks research agent, has explicit commit semantics, and the cookbook's Modal hosting guide warns about this. If a workload has many sandboxes writing many sessions concurrently and writes are lost, the guide recommends switching to a `SessionStore` backed by Modal `Dict` or an external store. The guide adds that the Tier 3 Kubernetes deployment uses this too.